`ant`, the CLI, can act as a self-hosted worker for Claude Managed Agents (beta), with a narrower feature set than the SDK workers. It polls the queue continuously (always-on), can launch one sandbox per session, and works with memory stores using the default sync settings. It cannot run custom tools, and it cannot be triggered by webhooks.